**Anthropic Cookbooks compared with five things they are not**

The cookbook-audit skill in the anthropics/claude-cookbooks repository is a rubric-based guide for reviewing cookbook notebooks. It describes cookbooks as mainly action-oriented, with understanding brought in strategically, a philosophy that it calls "Action + Understanding" and says is informed by the Diataxis framework. It also distinguishes cookbooks from five other kinds of material.

| A cookbook is not | What the cookbook does instead |
|---|---|
| A pure tutorial | It assumes basic technical skills and API familiarity, states its prerequisites clearly, and directs users to the Academy to learn more on topics. |
| A comprehensive explanation | It leaves out subjects such as transformer architecture and probability theory and serves the user's immediate need. |
| A reference doc | It links to the appropriate documentation as needed and does not exhaustively document every parameter. |
| Simple tips and tricks | It avoids "hacks" that only work for the current model generation, and it does not over-promise and under-deliver. |
| Production-ready code | It showcases use cases and capabilities, not production patterns, so excessive error handling is not required. |

The skill gives a reason for the second row. Users follow cookbooks to solve problems they face today. They are busy, in the midst of learning or building, and they want to apply what they learn to their immediate needs.

The table also shows where omitted material goes. A reader who lacks background on a topic is sent to the Academy, and a reader who wants the details of a parameter is sent to the documentation.